# Three places to inspect before retiring a self-hosted Claude Managed Agents deployment

Self-hosted Claude Managed Agents spreads its data across storage that you run. When a deployment is being retired, these three areas are easy to miscount.

## Session workspaces

Each session has `/workspace` files, and their fate depends on the container platform. On Docker Compose, they stay in a volume on the Docker host until the stack removes that volume. Stopping the stack is not a cleanup step, because a stopped stack removes no volumes. While the files remain, everyone in the host's `docker` group can read them, and that includes clones of private repositories. On Kubernetes, a session's `/workspace` volume can stay after the session is deleted, so check for volumes that outlived their sessions.

## Files

If the Files API was turned on, each file left data in two locations. The file store, which is a bucket or a directory, has the contents. The database has the file's name, size, and owner. An inventory needs an entry for both.

## Vault credential secrets

Find out whether a secret manager was configured, and when. The server puts the secret of each new vault credential in the secret manager rather than in the database, but only from that point on. Suppose the server stored one credential's secret in its first month, the secret manager was configured in the second month, and another credential was created in the third. The first secret is still in the database, and the second is in the secret manager. Both systems belong on the list for that deployment.